An identifier beginning with `global.anthropic.`, such as `global.anthropic.claude-fable-5-2` or `global.anthropic.claude-mythos-5-2`, is an example of an inference profile ID, and it goes with one endpoint only. That endpoint is `bedrock-runtime` on Amazon Bedrock, the sole Bedrock endpoint for Claude Fable 5.2 and Claude Mythos 5.2. An organization needs verification through Anthropic's verification programs before it can use Claude Mythos 5.2 there.